`POST /v1/user_profiles/{id}/action_urls` creates the enrollment link that sends an end customer to Anthropic's Verification Portal to link their user profile, and it is not available on Microsoft Foundry. If you use a Microsoft Foundry deployment hosted on Anthropic, create the link from the Claude API organization that created the user profile.